An energy utility runs its Claude Enterprise MCP tunnel stack on two Kubernetes clusters, both managed with Argo CD. An operator wants to expose a new outage-map MCP server and is about to edit the values for the first cluster only.

Adding a route, the mapping from a name to an internal server, has to be done on each cluster or host that runs the tunnel stack. With Argo CD, automated sync should be turned off for these steps. On each cluster, the operator works in this order:

1. Check that the proxy's server certificate covers the route's new hostname.
2. Add the route under `gateway.config.routes` in the chart values.
3. Check the shared proxy settings.
4. Apply the change to the running tunnel stack.

She turns off automated sync, completes the steps on the first cluster, and repeats them on the second.